**Small fix or full re-interview in Claude for Legal**

How a team updates one of Anthropic's Claude for Legal plugins depends on the size of the change. A material shift (new jurisdiction, new contract lifecycle management system or CLM, new policy) calls for a full re-interview:

```
/<plugin>:cold-start-interview
```

Correcting an escalation threshold, adding an integration or recording a policy update needs only a direct edit to the practice profile. Plugin updates leave that profile in place, and its path is `~/.claude/plugins/config/claude-for-legal/<plugin>/CLAUDE.md`.